**From Hypothesis to Submission: Stages Covered by Claude for Life Science Teams**

Anthropic describes Claude for Life Science Teams as support for a whole project: Claude works through problems alongside the team, with full citations and audit trails, "from your first hypothesis to the final submission." The offering carries the tagline "Chase the science that was out of reach." Three customer testimonials on its page can be placed in order along that path.

**Stage 1: Reviewing the literature.** A medicines company explained that speed matters in its business because patients are waiting. It connects Claude through MCP to trusted resources like PubMed, and it said this is accelerating literature reviews that once took days. The company's teams can then concentrate on advancing science and technology.

**Stage 2: Running clinical trials.** Evinova's contribution is a forecast. It predicted that the clinical trial of 2030 will be designed by AI, managed by intelligent agents and continuously optimized in ways beyond human bandwidth at scale. Evinova attributed the success of its partnership with Anthropic to a shared view that AI in clinical development must be safe, explainable and accountable.

**Stage 3: Preparing regulatory documents.** At Cepheid, a Danaher company, the assay development team is using Claude to accelerate how it drafts and refines regulatory documentation for diagnostics that are in development. The testimonial describes this as moving faster than a traditional release cycle. It also refers to an Ebola outbreak that was under way when the statement was made. For that outbreak, the company said it was relying on its Xpert Hemorrhagic Fever test, which detects the Ebola Bundibugyo strain.